**I figured customer-managed encryption keys were just an extra setting that everything in Claude runs on top of. Will Claude Security keep scanning after we turn them on?**

It won't. Claude Security doesn't work with customer-managed encryption keys (CMEK), and turning CMEK on turns off Claude Security for your organization. The effect applies to the organization, not just to a single project or user. Claude Security is the Enterprise beta that continuously scans codebases for vulnerabilities and suggests patches for human review, so let the people who rely on those scans know before anyone enables CMEK. The two can't be used together in the same organization.